# Questions and Answers: What Can a Claude Managed Agents Session Do?

Claude Managed Agents runs Claude as an autonomous agent. A *session* is one running agent instance, and its *sandbox* is where commands run and files live.

**Which tools come built in?**
There are four kinds: Bash, file operations, web search and fetch, and MCP servers. The last kind connects the agent to external tool providers.

**Can the agent execute a script, or only look at it?**
It can do both. The Bash tool runs shell commands inside the sandbox, and the file operations tools handle the files there.

**What exactly counts as a file operation?**
Five actions are included: read, write, edit, glob and grep. All five act on files in the sandbox.

**MCP servers are built in. Does that include MCP tunnels?**
No. MCP tunnels belong to a research preview that is more limited than the Managed Agents beta around it. Dreaming has the same status. Turning on either one takes an access request through the form at https://claude.com/form/claude-managed-agents.

**Is there a model on which Managed Agents has left beta?**
No model has a different status. Managed Agents is in beta on every model.

**Does choosing another platform change that?**
The beta label holds on all four platforms: the Claude API, Amazon Bedrock, Claude Platform on AWS, and Claude Models on Google Cloud (Anthropic managed). On the three cloud platforms, some features and session behavior differ from the Claude API, so check each platform's documentation before relying on a feature there.